**Q: What is Pressmaster, and what does it do with Claude?**

Pressmaster (Pressmaster.ai) is a North American software startup that builds on the Claude Platform. Its product extracts the thinking of founders and executives and turns it into thought leadership content, meaning published ideas that build a leader's credibility, for each channel where that person needs to appear. The company was built on a specific bet: the valuable part of content is the thinking behind it, not the writing itself. Anthropic's Pressmaster case study contrasts this with most AI writing tools, which it says produce more content faster but with output that sounds like everyone else's. Pressmaster aims instead to draw out a person's own ideas and render them faithfully.